"Fill out this PDF based on what you know about me" is a request that needs form-specific guidance. Handling it with the `pdf` Skill, Claude (for example `claude-sonnet-5-5`, one of the models that support Skills) first uses bash to read `/mnt/skills/pdf/SKILL.md`, finds a reference there, and continues to `/mnt/skills/pdf/forms.md`. A user who only wants text extracted causes no such second read: under the custom `pdf-processing` Skill, `FORMS.md` stays on disk. The rule behind both outcomes belongs to Agent Skills, whose extra files enter context only when a task requires them.